**Q: Hi! I've got captions running in my Zoom Video SDK web app, and now I'd like to tell Zoom which language a person is actually talking in. How's that done?**

Call `setSpeakingLanguage` on the transcription client, the object returned by `client.getLiveTranscriptionClient()`, and pass it a language value. In the live transcription guide that ships with the partner-built Zoom plugin for Claude, the value comes from `LiveTranscriptionLanguage`, which is imported from the `@zoom/videosdk` package. The call is awaited. For a user who speaks English it looks like this:

```javascript
import { LiveTranscriptionLanguage } from '@zoom/videosdk';

// Set the language you're speaking
await transcriptionClient.setSpeakingLanguage(
  LiveTranscriptionLanguage.English
);
```

Translating the captions into another language is handled by a separate method, `setTranslationLanguage`.